**Transport-adjacent security (MCP Security IG)**

The Model Context Protocol (MCP) Security Interest Group covers transport-adjacent security, which means secrets handling, process isolation and unauthenticated surface area. It addresses these for stdio and other non-HTTP transports, where the MCP HTTP authorization specification does not apply. Transport wire security is a separate matter and out of the group's scope: TLS, mTLS and certificate handling belong to the Transports Working Group.